**Q: We run Claude Code through Amazon Bedrock and aren't on Claude Enterprise. A colleague says only Enterprise admins can put a ceiling on effort. Is that right?**

That's only half of it. Claude Code gives an organization two ways to cap the effort level. The first, per-role effort limits, is indeed set by organization admins on a Claude Enterprise plan. The second is the `maxEffortLevel` managed setting, which enforces the cap on the client and is available with every plan and provider, Amazon Bedrock, Google Cloud's Agent Platform, and Microsoft Foundry included. For your Bedrock setup, `maxEffortLevel` is the one to use.

If an organization has both in place for the same model, Claude Code applies whichever of the two caps is lower.